**Two personal Claude agents at Cyera, compared**

Anthropic's case study of Cyera, a cybersecurity company that rolled out Claude Cowork to about 1,500 employees, describes workflows that individuals set up for themselves underneath the team-level ones. Two are compared here: one belonging to the privacy and GRC (governance, risk and compliance) analyst, and one belonging to Steve Klementowski, the VP of AI.

| | Back-catalog agent | Direct-message (DM) triage |
|---|---|---|
| Owner | Privacy and GRC analyst | Steve Klementowski |
| Starting point | He publishes something new | His Slack messages, checked for whether he has replied |
| What it reads | Everything he has ever posted in the domain | Calendar, Google Drive, Notion, past call recordings and Snowflake |
| What it produces | Flags on what newer policies have invalidated, plus tickets assigned to him | Draft responses he sends with a click |
| Reported result | A cleanup done maybe once a month moved to every week | Up to 30 minutes saved per run |

The results differ in kind. Klementowski's triage is measured in time saved, while the analyst's agent made a task happen more often.

Joe Tustin, Principal Technologist, Applied AI at Cyera, described a company-wide reallocation of time: "People are finding it's not that it was never part of their job, but they never had time to do that part of their job." He also thought people enjoyed it a lot more once they were creating things because they were having fun.

Klementowski tied further progress to practice. "Learning these tools requires time in them, so we have to invest in enablement," he said, adding that Cyera was now focusing on the most strategic projects it could take on and on helping to level up its teams.